One round of thinking per turn, placed at the very start, is the default for extended thinking on the Claude API across its supported models, `claude-sonnet-4-6` and `claude-haiku-4-5-20251001` among them. A turn with three tool calls therefore shows no thinking after any of the three results. To change that on a request with a `budget_tokens` budget, send the beta named `interleaved-thinking-2025-05-14`. Check model support first, because it takes effect only on some models. It does nothing on Claude Opus 4.6, where adaptive thinking is the route. Extended thinking itself is deprecated.